**Q: I'm new to the MCP Events extension. How do I open a live connection so the server sends me emails as they arrive instead of me polling?**

Use push delivery. In the Model Context Protocol Events extension (SEP-3415, created 2026-10-05, Final status), the client sends a JSON-RPC request with the method `events/stream`. On Streamable HTTP you POST it to the MCP endpoint; on stdio you write it to stdin.

```json
{"jsonrpc":"2.0","method":"events/stream","id":1,"params":{"name":"email.received","arguments":{"from":"*@anthropic.com","redact_pii":true},"cursor":null,"maxAgeMs":300000,"heartbeatMs":15000}}
```

`name` picks the event type and `arguments` are its subscription parameters. `cursor` is the opaque resume position. `heartbeatMs` is optional and only suggests a keepalive interval. Delivery modes are advertised per event type, so check that this type supports push. SEP-3415 records the design as accepted; the current MCP specification is authoritative for later changes.